**Where source type `"direct"` comes from in Claude Enterprise groups**

When an RBAC Group in a Claude Enterprise tenant is created via the Claude API rather than provisioned by an identity provider, its source type is `"direct"`. An administrator who needs a new group sends a POST request with no group ID in the path. The beta operation that handles it is named Create RBAC Group:

```
POST /v1/organizations/rbac_groups
```